The `limit=1` setting on the Claude API's List Eligibility Lists endpoint, part of the beta User Profiles area, serves as a change check. Because the endpoint orders versions newest first, sending `limit=1` targets the newest version of the list that `policy` names. A platform then compares the returned `id` with the `id` of the version it already holds to learn whether the newest version has changed. The call works only for platforms that Anthropic has approved for this.

```
GET /v1/user_profiles/eligibility_lists
```